A developer at a publishing house is building a small internal page showing which departments each manager can run Claude usage reports on. His parser looked only at group changes and missed a manager who had been given access to a whole cost center.

Smart Reports scopes can follow a directory attribute as well as groups, and the Claude Compliance API (`GET /v1/compliance/activities`) reports those changes in separate fields of the `claude_insights_resource_access_updated` activity. `added_scope_attribute` names the attribute, such as "department" or "cost_center", and is unset when no attribute value was added. `added_scope_attribute_values` holds the added values exactly as the customer's directory carries them. On the other side, `removed_scope_attribute` names the attribute of the removed values, unset when none was removed, and `removed_scope_attribute_values` lists them. His parser should read each attribute name together with its values array and treat all four fields as optional.